A supervising partner receives a research report through Claude, full of linked citations and quoted excerpts. He asks whether Claude was meant to trim, reword or rearrange it on the way to him.

The answer under the `cocounsel-legal:deep-research` skill is no. This skill, part of the CoCounsel Legal plugin, tells Claude to present the Westlaw Deep Research report verbatim. The report arrives in a field named `answer_text`, and Claude is to paste its contents into the response "with no edits, additions, removals, or restructuring." The skill gives the reason: the payload contains markdown, HTML anchors, inline anchor citations, blockquoted source excerpts and horizontal rules, and "every element is intentional and must remain." Shortening the report or reordering its parts would go against that instruction, and so would adding text to it.